# Version checklist before deploying `disableSideloadFlags`

The managed Claude Code setting `disableSideloadFlags` rejects `--plugin-dir`, `--plugin-url`, `--agents` and `--mcp-config`, and it needs v2.1.193 or later. Several of its effects depend on newer versions, so compare installed versions with this list.

**Claude Code**

- **v2.1.239:** Before this version, a cloud session that received a server-delivered `--mcp-config` was blocked from starting.
- **v2.1.268:** Before this version, cloud sessions that dropped server-delivered MCP entries, at startup or mid-session, also lost a Claude Tag session's Slack tools.
- **v2.1.280:** From here on, a plugin folder named in `CLAUDE_CODE_PLUGIN_DIRS` makes Claude Code exit at startup. The error names the variable and tells the user to unset it.
- **v2.1.301:** From here on, an Agent SDK call to `reloadPlugins()` with plugin folders in `addPlugins` fails with an error. The session keeps running on the plugins it had.

**Claude Desktop**, when the key is deployed to the device by MDM, OS-level policy or a managed settings file

- **v1.37937.0:** Earlier versions failed to start Code sessions on the user's machine. On this version or later they start without the plugins that the desktop app manages, such as those synced from claude.ai or deployed through the app, and without the skills enabled for the user's claude.ai account. Plugins installed from marketplaces in managed settings load as usual.
- **v1.44121.0:** Earlier versions failed to start Cowork sessions on the user's machine. On this version or later the app withholds the same plugins, while the skills inside them and the account's claude.ai skills remain available.